`setImmediate(...)` is what the Zoom plugin's production webhook server example uses to process events asynchronously. Once a request's signature has been verified, the server schedules `handleEvent(event, payload)` inside `setImmediate`, with a `.catch` that logs any error from the handler. It then sends status 200 right away, so Zoom receives its response within 3 seconds. The example is in the anthropics/knowledge-work-plugins repository.

```javascript
    // Handle event asynchronously
    setImmediate(() => {
      handleEvent(event, payload).catch(error => {
        console.error('Error handling event:', error);
      });
    });

    // Respond immediately (within 3 seconds)
    res.status(200).send();
```